Preparing alert queues, reviewing expert-call transcripts, answering questions about policy, giving marketing materials an initial pass and keeping up with regulatory change are all middle-office compliance tasks at an investment firm. In each of these five areas, compliance teams work with Claude, according to "The AI investment firm", a guide published by Anthropic.